**Q: What subjects does Claude Academy's "AI Capabilities and Limitations" course actually cover in the middle? I assumed each topic was a single lesson.**

Each core topic gets two lessons, not one. The course has four core sections: Next Token Prediction, Knowledge, Working Memory and Steerability, in that order. Every one of them starts with a lesson that carries the topic's own name and follows it with a "Try It Out" lesson. The pairs look like this:

- "Next Token Prediction", then "Try It Out: Next Token Prediction"
- "Knowledge", then "Try It Out: Knowledge"
- "Working Memory", then "Try It Out: Working Memory"
- "Steerability", then "Try It Out: Steerability"

Together these four sections account for eight of the course's 13 lessons.